**Claude Code error: "This session's saved conversation is no longer on disk"**

Claude Code prints this message when you open a background session that ended while the background service was off, and transcript cleanup has since deleted the conversation it saved. A machine left off for weeks is a typical cause. Opening an ended session's row normally resumes the saved conversation. Here nothing remains to resume, so Claude Code v2.1.248 and later refuses instead of running the session's original prompt again without asking you.

```text
This session's saved conversation is no longer on disk (it ended while the background service was off, and old transcripts are cleaned up), so there is nothing to resume.
```